**Setting length, format, content and tone for Claude**

Suppose a response from Claude needs to stay within a certain length, follow a particular structure or format, contain certain elements, or match a required tone or style. Each of these needs can be met by stating it in the prompt as a quality the output must have. A list of such statements is what Claude Academy's Building with the Claude API course calls output quality guidelines.